**Keeping a long workflow run free of permission prompts**

A lengthy Claude Code dynamic workflow, such as a codebase-wide bug sweep or a 500-file migration, can raise permission prompts as its agents call tools. This happens because the subagents (workers launched by the workflow script) operate under your own permission rules. The fix comes ahead of the launch: work out which tools those agents will use and put them in your allow rules first.